**Q: I assumed checking its own work was something Claude either does or doesn't do, and that I have no say in it. Is that right?**

You do have a say. As the developer, you can guide Claude to inspect its environment, meaning observe the results of its actions, by writing instructions for it in the system prompt. This guidance becomes especially important for complex agent tasks. Video generation is a good illustration: an agent might be asked to create a video on Python and post it to social media, with tools such as bash available. Its system prompt can spell out checks, for instance extracting screenshots from the video with FFmpeg or comparing the generated content with the original requirements.